`modelcontextprotocol.io/related-task` is a `_meta` key defined by SEP-1686 (Tasks), the Model Context Protocol proposal created 2025-10-20 and kept as a record of the experimental tasks feature in the `2025-11-25` specification. Its value is an object holding a `taskId`. Every request, response and notification associated with a task MUST include it, which links each message to its originating task across the whole request lifecycle.

```json
{
  "modelcontextprotocol.io/related-task": {
    "taskId": "786512e2-9e0d-44bd-8f29-789f320fe840"
  }
}
```